`output-300k-2026-03-24` is a beta header for the Message Batches API that allows up to 300k output tokens. It is supported on Claude Opus 5.5, Claude Opus 5, Claude Sonnet 5.5, Claude Sonnet 5, Claude Haiku 5.5, Claude Opus 4.8, Claude Opus 4.7, Claude Opus 4.6 and Claude Sonnet 4.6. Claude Opus 4.5 does not appear in that list of models, and its maximum output on the synchronous Messages API is 64K tokens.